**Signing in to Endor Labs from Claude Code on macOS, Linux, or Windows**

Browser-based OAuth and API key credentials are the two ways a Claude Code user can authenticate when a plugin sets up endorctl, the Endor Labs command-line tool. The user's machine can run Windows, Linux, or macOS, and a Mac can be either Intel or ARM. These platform and authentication options belong to the Endor Labs Agent Kit plugin.